Ingrid archived a memory store last week, and now it is missing from the list that her Terraform configuration produces for her research group. That is the default behavior of `anthropic_beta_bedrock_memory_stores`, a data source in the Anthropic Terraform provider, which is in public beta. It leaves archived memory stores out of its results because the optional Boolean argument `include_archived` defaults to false. Setting it to true includes them.

```hcl
data "anthropic_beta_bedrock_memory_stores" "with_archived" {
  include_archived = true
}
```

With that change, the read-only `items` list holds archived stores alongside the others. To tell them apart, Ingrid reads each item's `archived_at` attribute, a String that gives the time the store was archived and is null if it hasn't been.